**How do I word a prompt so Claude actually sticks to our brand guide? I don't want to spend review time fixing the tone.**

Tell Claude that the guidelines are non-negotiable. The wording used in the Claude Cowork on-brand content prompt is:

```
Hold our voice and the approved messaging exactly
```

That phrase treats the brand guide as a constraint on the writing and not as inspiration to draw from loosely. The payoff comes at review, which becomes a question of whether the piece fits instead of an exercise in rewriting tone. Keep the brand guidelines in the working folder you point Claude at, so it writes against your real guide.